A Claude Tag bundle can be taken off a Slack workspace or channel immediately without opening the bundle's page. The condition is that the bundle was attached directly to that place; it doesn't matter which of the two pages was used to attach it. On the workspace's or channel's page, the admin looks under **Claude's access**, opens the bundle's row menu, and selects **Remove from** plus the name of the place.